**A healthy first host can hide an expiring copy elsewhere**

Renewal may succeed on the Docker Compose host that was set up first while an added host still holds the earlier certificate. For a Claude Enterprise MCP tunnel whose server certificate is issued by setup, only that first host renews, at intervals of about 60 days. Once the copy on an added host expires, requests fail. If you are the issuer instead, every host needs its own renewal. The value to alert on, host by host, is the certificate expiry date.